**Read-only access should at least let me open the Claude Console and browse, shouldn't it? I have `AnthropicReadOnlyAccess` on Claude Platform on AWS.**

It doesn't. Opening the Claude Console requires its own IAM action, `aws-external-anthropic:AssumeConsole`, and your policy grants only `Get*`, `List*` and `CallWithBearerToken`.

A principal can get the action in three ways. `AnthropicFullAccess` includes it through its `aws-external-anthropic:*` grant. `AnthropicLimitedAccess` includes it only under a condition, which the AWS Managed Policy Reference entry for that policy sets out. A custom policy can also grant `aws-external-anthropic:AssumeConsole` directly. The action does not bind to a workspace ARN, and a role limited to one workspace should not have it.